**Q: We'd like staging traffic to have its own budget and throughput caps, apart from production. Do we need a second Claude Console organization for that?**

Adding a workspace does the job. Each Claude Console organization, the kind used for building with the Claude API, comes with a default workspace, and you can create further ones within the same organization. One per environment or one per team are typical layouts.

A workspace that you add can be given its own spend limits and its own rate limits, and it can have its own set of members. For your case, you could add one workspace for staging and another for production, set separate limits on each, and pick who belongs to which.